**Four Go calls that return a Bedrock memory store**

Creating, fetching, updating or archiving a memory store in the beta Bedrock namespace of anthropic-sdk-go always produces `*anthropic.BetaManagedAgentsBedrockMemoryStore`. Creation posts to /v1/memory_stores. The path /v1/memory_stores/{memory_store_id} answers GET for a fetch and POST for an update, while archiving posts to /v1/memory_stores/{memory_store_id}/archive. These operations are `New`, `Get`, `Update` and `Archive` on `client.Beta.Bedrock.MemoryStores`.

```go
var newParams anthropic.BetaBedrockMemoryStoreNewParams
store, err := client.Beta.Bedrock.MemoryStores.New(ctx, newParams)

var query anthropic.BetaBedrockMemoryStoreGetParams
store, err = client.Beta.Bedrock.MemoryStores.Get(ctx, memoryStoreID, query)

var updateParams anthropic.BetaBedrockMemoryStoreUpdateParams
store, err = client.Beta.Bedrock.MemoryStores.Update(ctx, memoryStoreID, updateParams)

var body anthropic.BetaBedrockMemoryStoreArchiveParams
store, err = client.Beta.Bedrock.MemoryStores.Archive(ctx, memoryStoreID, body)
```